**`Plugin "<name>" not found in marketplace "<marketplace>"` in Claude Code**

This error follows `/plugin install <name>@<marketplace>` or `claude plugin install <name>@<marketplace>`. It means the plugin name is absent from your machine's copy of that marketplace's catalog. It can also appear when you haven't added the marketplace. If the message says that, follow the step it gives. If it doesn't, run this in your shell:

```shell
claude plugin marketplace update <marketplace>
```

Output of `Marketplace '<marketplace>' not found` means you need to add the marketplace first.